"Which run do I point it at?" asks a developer on a fitness-coaching product. A colleague started an agent that builds workout plans, and she would like to follow that run from her terminal but never saw how it was launched.

`ant beta:sessions connect` (`ant` CLI 1.32.0 or later) takes one identifying argument: the ID of a Claude Managed Agents session in her workspace. There are three places to copy it from. It appears in the response returned when the session was created, in the output of `ant beta:sessions list`, and in the Claude Console. Since she doesn't have the create response, listing is the quickest route:

```bash
ant beta:sessions list
ant beta:sessions connect sesn_011CZkZAtmR3yMPDzynEDxu7
```

The second line uses an example ID; she substitutes the one she copied. The terminal then loads that session's transcript and follows it live.